The weekly operations report at a biotech startup credits its admins with every granted ask for more Claude spending. One week it shows a grant that no admin remembers clicking.

The report draws on spend limit increase requests from the Spend Limits API, which serves Claude Enterprise organizations only. The `approved` status there is broader than the developer assumed. It means the request was resolved with approval in one of three ways: an admin approved it explicitly, another admin action raised the member's spend limit, or Anthropic support raised a spend limit on the organization's behalf. The report should therefore say "resolved with approval" without naming an explicit approver.

The `denied` status means that an admin declined. It does not lock the member's limit, because an admin can still raise that member's spend limit directly at any time.